Amazon Bedrock's model list for threshold compaction (Messages API, beta; older context is summarized at a token trigger) is shorter than the one for Amazon Bedrock (bedrock-runtime). It covers Claude Opus 5.5, 5, 4.8 and 4.7; Claude Sonnet 5.5 and 5; Claude Haiku 5.5; Claude Fable 5.1 and 5; and Claude Mythos 5.1 and 5. Six models are absent from it: Claude Opus 5.6, Opus 4.6, Sonnet 5.6, Sonnet 4.6, Fable 5.2 and Mythos 5.2.